**Why a caching speed test asks for a brief answer**

The total time of a Claude API call covers both processing the input and generating the output. Asking for only a few words, such as the title of a book, keeps the generation portion small when cached and non-cached calls are compared. That small portion matters because the feature being measured, prompt caching, shortens only the handling of the input and leaves response generation time as it was.